**Access control on Claude Platform on AWS: the managed policies**

Claude Platform on AWS is the Anthropic-operated way to reach the Claude API through an AWS account. Authorization runs through AWS Identity and Access Management (IAM), where a principal is the identity that makes a request and a policy states which actions that identity may perform. An administrator can write a policy by hand or start from a managed policy, which AWS supplies ready-made for a common pattern of access.

Five managed policies exist for this product:

- `AnthropicFullAccess`
- `AnthropicReadOnlyAccess`
- `AnthropicInferenceAccess`
- `AnthropicLimitedAccess`
- `AnthropicSelfHostedEnvironmentAccess`

Although each name begins with "Anthropic", the provider of all five is AWS.

Permission to call Claude has a second part that lies outside the `aws-external-anthropic` action namespace. Each principal that calls the API, whether it signs with SigV4 or presents an API key, must be allowed two AWS Security Token Service (STS) actions: `sts:GetWebIdentityToken` and `sts:TagGetWebIdentityToken`. The gateway calls STS as that principal, obtains a JWT, and forwards the token to Anthropic.

Three of the managed policies are known to carry both STS actions already: `AnthropicFullAccess`, `AnthropicLimitedAccess`, and `AnthropicReadOnlyAccess`. Administrator access covers them too. A custom policy has to grant the two actions in its own statements. When either one is absent, the request is rejected with a 403 `permission_error` that names the denied action, even if every relevant `aws-external-anthropic` action has been allowed.